Duplicate callbacks on rejoin are avoided in a macOS Zoom Video SDK app by removing listeners during cleanup, along with leaving or ending the session and releasing helper and client resources. Deployment updates call for a separate precaution: SDK version compatibility should be checked again beforehand. Both pieces of advice appear in the Zoom plugin for Claude, under the Confirm Cleanup + Upgrade Posture heading of the Video SDK macOS 5-Minute Preflight Runbook.